**What argument does WithOptions expect?**

*I tried handing `client.WithOptions` a fresh settings object in the Anthropic C# SDK, then kept calling the same `client` variable. What's the intended pattern?*

Pass a lambda. It receives the options and returns a changed version built with a `with` expression: `options => options with { ExtraHeaders = ... }`. The second thing to fix is which object you call. `WithOptions` returns a copy of the client and leaves the original unmodified, so store the return value and call `Messages.Create` on it as usual:

```csharp
var copy = client.WithOptions(options => options with
{
    ExtraHeaders = new Dictionary<string, string> { ["anthropic-workspace-id"] = "wrkspc_other" },
});

var message = await copy.Messages.Create(new MessageCreateParams
{
    Model = "claude-opus-5-6",
    MaxTokens = 1024,
    Messages = [new UserMessageParam { Content = "Hello" }],
});
```